Component View is the embeddable, Promise-based integration option of the Zoom Meeting SDK for Web. According to the Zoom plugin's `zoom-meeting-sdk-web` skill, it is the view to use when a meeting has to be embedded in a specific area of the page, when the application is built with React, Vue or Angular, when the developer wants Promise-based async/await syntax, or when custom positioning and resizing is required.